# How to install the pull request review crew in GitHub Actions

These steps add the pull request review crew from the GitHub repository anthropics/claude-quickstarts to a repository of your own. The crew's CI README recommends a scratch repository for the first attempt.

1. Copy the folder `pr-review-crew/` into your repository as `tools/pr-crew/`. Leave out `tinyshop/` and `tests/`, because your own pytest run would otherwise collect their tests.
2. Copy `ci/review.yml` to `.github/workflows/review.yml`. That one file holds all five jobs: crew, write, recount, dismiss and queue.
3. Store your Anthropic API key as the repository secret `ANTHROPIC_API_KEY`.

If nothing starts, push any workflow first. The CI README reports that in a brand new repository, GitHub started no pull request runs until a workflow had run once on a push.

## The first weeks

Leave the default in `crew.toml` as it is:

```toml
mode = "observe"
```

While observing, the crew changes only its one comment and its neutral mark check, and your branch rules are untouched. The comment and `report.json` state how many people the crew would ask to approve. Its check is green whatever it finds, and a run that stopped early or reached its cap passes with a warning on the run.

No fixes are offered at this stage: no suggested change, no branch and no stacked pull request. Every finding is still listed in the comment, and the fixes and their tests are in the run's artifact. To have fixes offered while you watch, set:

```toml
[review]
offer_fixes = true
```

The CI README advises watching a few weeks of pull requests before turning on enforce mode. It says to look hardest at the ones that the crew would have let through with no person.